Lena is a freelance product designer hired to mock up a small interface that a client's developers will run inside Claude. She has been taking screenshots of Claude and tracing shapes by hand to guess what her panels should look like, and the work is slow.

The client's product is an MCP App, an interactive interface that appears within Claude's conversation. For these apps there is a Figma UI kit with components and patterns meant as a starting point, published in the Figma community at:

https://www.figma.com/community/file/1597641111449594397/mcp-apps-for-claude

Lena can open that file and build her mockups from its components in place of her traced screenshots. The kit is a place to start, and Anthropic's MCP App design guidelines still cover display modes, mobile layout, visual style and interaction patterns.